A maintainer of a shared repository notices that something runs before tool calls on a contributor's machine. She cannot tell whether it came from the project, the contributor's own settings, or company policy.

Claude Code logs `claude_code.hook_registered` through OpenTelemetry for each configured hook at session start, and three attributes settle her question. `hook_event` names the event type, such as `"PreToolUse"` or `"PostToolUse"`. `hook_type` gives the implementation: `"command"`, `"prompt"`, `"mcp_tool"`, `"http"`, or `"agent"`. `hook_source` tells where the hook is defined: `"userSettings"`, `"projectSettings"`, `"localSettings"`, `"flagSettings"`, `"policySettings"`, or `"pluginHook"`. To also see the matcher string from the hook configuration, she needs `hook_matcher`, which appears only when a matcher is set and this variable is on:

```bash
export OTEL_LOG_TOOL_DETAILS=1
```